Integrations such as Shopify, Segment, Meta and Stripe can be managed for a Pushwoosh project from an AI client, and so can the project's apps, its API tokens and access. The tool that covers this administrative side, alongside its messaging features, is a plugin listed in the Claude marketplace under the name Pushwoosh ManyMoney.